**Field checklist: using Claude's voice mode away from a desk**

Voice mode, in which you talk to Claude and hear its answers, is built to work best from a phone. Its most useful moments often come when your hands are busy:

- getting a briefing on the day ahead while you get ready
- learning a new topic during a commute, a workout, or chores
- developing an idea out loud when typing would slow you down
- practicing for an interview or an important conversation
- talking through a thought the moment it arrives

These settings can bring noise, weak connections, and low batteries, so run through the following checks.

**Microphone.** Claude needs microphone permission on the device. If your words come through wrong, confirm that permission, then speak clearly and at a normal pace.

**Noise.** Background sound can sometimes cause false interruptions. When Claude mishears you or keeps cutting in, move somewhere quieter or switch to push-to-talk, where you hold a button while speaking and release it when done. Shorter pauses between thoughts can also reduce interruptions.

**Connection.** Voice mode works best on stable internet. An unsteady link is worth checking both when replies sound choppy and when Claude goes silent.

**Battery and other apps.** Voice processing consumes more power than text, so make sure there's enough charge if audio cuts out. Closing apps that use heavy system resources is another fix for choppy replies.

**Usage limits.** Voice conversations count toward your plan's regular limits. If Claude stops responding, check whether you've reached them, and try exiting voice mode and entering it again.